**Worked example: a first Claude Code session in a brand-new repository**

Ravi uses Claude Code 2.1.277 (released September 18, 2026) on the Anthropic API. His repository has one commit, an AGENTS.md file and no CLAUDE.md.

1. **Project instructions load from AGENTS.md.** Version 2.1.277 added AGENTS.md support: when a project has no CLAUDE.md, Claude Code reads AGENTS.md in its place. Ravi does not need to write a second file. If he wants different behavior, he changes "Project instructions" in `/config`.

2. **He opens `/model`.** Fable is in the list and is not greyed out. The release made Fable always appear on the Anthropic API, greyed out only if the organization's settings disable it, so Ravi knows his organization has not disabled it.

3. **He installs a plugin that he already has.** He runs `claude plugin install` for it. Since 2.1.277, the command reports when the marketplace offers a newer version and names the command that updates it, `claude plugin update`. Ravi runs that next.

4. **He runs `/ultrareview`.** A new repository's first commit is reviewed in full, so his single commit gets covered. The release also improved the nothing-to-review messages, which say which case applies and offer a command that reviews the latest commit.

One caution applies if Ravi later automates the review. In non-interactive sessions, 2.1.277 changed `/ultrareview` to refuse when the repository has no base branch or shared history.